Keeping API costs down for students was Anthropic's stated reason for often favoring its lowest-cost model across the courses in the anthropics/courses GitHub repository. The README of the Prompt Engineering Interactive Tutorial ranked three models: Claude 3 Opus as the most intelligent, Claude 3 Sonnet as also more intelligent than the third, and that third as the smallest, fastest and cheapest. The tutorial was written for the last of these, Claude 3 Haiku.